# Troubleshooting: a memory store delete moved to Claude Platform on AWS

**Situation.** A command that deleted memory stores on the Claude API was copied for use on Claude Platform on AWS, and it doesn't return the deletion confirmation. The endpoint is the beta Delete a Memory Store call, which removes a store with its memories and memory versions permanently. Verify the store ID before every retry.

**Reference command for AWS.** Compare your version with this one line by line:

```bash
curl https://aws-external-anthropic.$AWS_REGION.api.aws/v1/memory_stores/$MEMORY_STORE_ID \
    -X DELETE \
    -H 'anthropic-version: 2026-10-21' \
    -H 'anthropic-beta: agent-memory-2026-07-22' \
    --aws-sigv4 "aws:amz:$AWS_REGION:aws-external-anthropic" \
    --user "$AWS_ACCESS_KEY_ID:$AWS_SECRET_ACCESS_KEY" \
    -H "x-amz-security-token: $AWS_SESSION_TOKEN" \
    -H "anthropic-workspace-id: $ANTHROPIC_AWS_WORKSPACE_ID"
```

**Check the authentication style.** `Authorization: Bearer $ANTHROPIC_API_KEY` belongs to the Claude API example, and a bearer token from `gcloud auth application-default print-access-token` belongs to the Google Cloud (Anthropic managed) example. The AWS form uses neither. It signs with SigV4 through `--aws-sigv4` and `--user`, and sends the session token in `x-amz-security-token`.

**Check the workspace header.** The endpoint lists three headers, each marked optional: `anthropic-version` (a string), `anthropic-beta` (an array of `AnthropicBeta`) and `anthropic-workspace-id` (a string). The AWS example sends all three, whereas the Claude API example has no `anthropic-workspace-id`, so a copied command lacks it.

**Check the version and beta values.** Every documented example pairs `anthropic-version: 2026-10-21` with `anthropic-beta: agent-memory-2026-07-22`. These two lines stay the same across platforms.

**Check the host.** The AWS host is `aws-external-anthropic.$AWS_REGION.api.aws`, in place of `api.anthropic.com`.